A litigation timeline may be needed as a working timeline, as a statement of facts (SoF), or as a view specific to one witness. All three come from a single command in the litigation-legal plugin of Anthropic's anthropics/claude-for-legal GitHub repository. The user names the matter by its slug and picks the variant with a flag whose values are `working`, `sof` and `witness-[name]`. The command is `/chronology`, and its declared arguments are:

```
argument-hint: "[slug] [--format=working|sof|witness-[name]]"
```